**Finding the tool types in the Anthropic C# SDK**

At a car-rental desk, staff want to ask Claude which vehicles are free and have it consult the fleet database. The C# developer needs three kinds of class: something to describe the lookup, something to represent Claude's request to run it, and something to carry the answer back.

For calls through `client.Messages.*`, the Anthropic C# SDK keeps all three in one non-beta namespace:

```csharp
using Anthropic.Models.Messages;
```

The tool definition classes have names that begin with `Tool` (`Tool*`). `ToolUseBlock` represents the tool call, and `ToolResultBlockParam` holds the result that the app returns.

Should the rental app later send these requests through `client.Beta.Messages.*`, the tool types change with the path. The beta-endpoint versions are named `BetaTool*` and come from `Anthropic.Models.Beta.Messages`.